The home screen of a property-management company's internal admin app shows a "last checked" time beside its list of Claude Enterprise security controls. The developer currently stamps that time from the app server's own clock.

The Compliance API's Security posture endpoint supplies the right timestamp. It evaluates every control at the moment of the call, and the `evaluated_at` field in the response holds the time of that evaluation, such as `"2027-02-09T09:00:02.417305Z"`. The app should display that value.

```bash
curl --fail-with-body -sS \
  "https://api.anthropic.com/v1/compliance/organizations/91012d09-e48b-438e-a489-1bebfd8fa6f9/security_posture" \
  -H "x-api-key: $ANTHROPIC_COMPLIANCE_ACCESS_KEY" \
  -H "anthropic-version: 2026-10-21"
```

The call needs a Compliance Access Key that covers the organization and holds `read:compliance_org_data` or `read:org_audit`. Each call reads one organization. A change from the last few minutes might not show yet, even in a freshly evaluated response.